The tokenization method is the way text gets divided into tokens, the smallest individual units of a language model. Choosing one method over another can impact three things: the model's performance, the size of its vocabulary, and its ability to handle out-of-vocabulary words. Claude models do not all tokenize alike, as Claude 4.7 and later models and Claude Mythos Preview use a newer tokenizer than earlier models.